**Delegating a job and coming back when it is done**

Elena, an office manager, has a folder of disorganized event files and a summary document due by the afternoon. Working through it with Claude one message at a time would keep her at her desk, and she has meetings all morning. She would prefer to describe the outcome once and walk away.

Cowork is the Claude product for this way of working. In Cowork, a person hands Claude a goal on their desktop and comes back later to completed work. The results range from polished documents to organized files and synthesized research. Elena gets Cowork, states her goal (sort the event files and produce the summary), goes to her meetings, and checks back afterward. Cowork is the choice when the need is "give Claude a goal and check back."